A city historian's research tool loads decades of digitized council minutes, roughly 450,000 tokens, so Claude can trace how a riverfront park came to be built. The developer's prototype uses Claude Sonnet 4.5 on Amazon Bedrock's `bedrock-runtime` endpoint and chops the minutes into batches, stitching the answers together afterward.

The batching comes from the model's context window, the number of tokens it can hold at once. On `bedrock-runtime`, Claude Sonnet 4.5 has a 200k-token window, as do Claude Opus 4.5, Claude Opus 4.1 and Claude Haiku 4.5. Claude 4.6 and later models have a 1M-token window there. Moving to one of those, such as Claude Opus 4.6, puts 450,000 tokens within the window. A separate ceiling still holds: Bedrock limits a request payload to 20 MB, which large documents might reach before the token limit.